**Can I put the file contents straight into sessions.create?**

*First week with Claude Managed Agents in TypeScript. I expected session creation to take my file stream. What does it want?*

It wants a `file_id`, so this takes two calls. The Files API upload comes first and returns a file object. Its `id` then goes into the session's `resources` array as a `type: "file"` entry:

```ts
const file = await client.beta.files.upload({
  file: fs.createReadStream("inventory.csv"),
});

const session = await client.beta.sessions.create({
  agent: agent.id,
  environment_id: envId,
  resources: [
    { type: "file", file_id: file.id, mount_path: "/inventory.csv" }
  ],
});
```

Here `agent` is an agent you already created and `envId` is your environment's ID. With that `mount_path`, the agent reads the file at `/mnt/session/uploads/inventory.csv`. A bad `file_id` surfaces on the create call itself.